**What does Claude keep when I send a JSON schema under zero data retention?**

*Structured outputs plus ZDR: what gets stored? Same answer for strict tools?*

Structured outputs on Claude Platform have qualified eligibility for zero data retention (ZDR), and restrictions apply to Covered Models. Neither your prompts nor Claude's outputs are stored. The one item that is cached is the JSON schema itself, which is held for up to 24 hours counted from the last time it was used.

Strict tool use, meaning tools defined with `strict: true`, gets the same treatment, because it runs through the same grammar pipeline as JSON outputs. In both cases the schema is the only cached piece.